**Do I have to turn a telemetry destination back on before I can test it? Ours is disabled right now.**

You can leave it disabled. The Claude API's beta endpoint `POST /v1/organizations/telemetry_destinations/{destination_id}/test` works on a disabled destination too: it sends the single `anthropic.test` span with the destination's registered headers and reports the answer in `result`.

Running the test doesn't enable the destination, because testing never changes its `state`. That lets you check whether a disabled destination answers with a 2xx status while it stays disabled.